Claude Tag settings for Slack can be set at more than one settings level, so a value alone does not show where it was set. Six settings can be traced to their origin: whether Claude is on (`enabled`), where its sessions run (`environment_id`), what it does while a Slack guest is in a channel (`guest_policy`), its `instructions`, its `model` and its `reply_mode`. The Anthropic Terraform provider reports the origin of each in a member of the same name under `sources`, a read-only block of the `anthropic_beta_claude_tag_slack_workspace` data source.